Kwame is preparing a startup for tutoring centers. His list of rivals holds two names, both of which sell nearly the same thing he plans to sell, and he has an easy rebuttal for each.

An exercise in Anthropic's Founder's Playbook widens that list. It has the founder ask Claude to map the competitive landscape by tier:

- direct competitors
- indirect competitors
- potential acquirers
- adjacent players who could move into the space

The second step is to ask Claude to argue why each tier poses a genuine threat to his success, "not just the version of the threat that's easiest to dismiss." The exercise counters what the guide calls competitor neglect, the habit of underweighting what others in the same space are doing while concentrating on one's own vision and execution.